The research project has ended, and Ingrid, who administers Slack for a university lab, wants Claude to stop having the project's package of repositories and credentials attached to its channel. Her cleanup job sometimes runs twice, so she also needs to know what a second attempt does.

In Claude Tag, the package is a Bundle, and its attachment to a Slack channel or Slack workspace is a Bundle Target. The beta Claude Tag API removes the attachment with Detach Bundle:

```
DELETE /v1/organizations/claude_tag/bundles/{bundle_id}/targets/{target_id}
```

The same endpoint detaches a Bundle from a channel or from a workspace, and `target_id` identifies which attachment goes. A repeated detach returns 404. Ingrid's job should expect that status on its second run against the same Bundle Target, since the first run has already detached the Bundle.